**What a replacement summary has to contain**

After compaction, a computer use agent works from a summary and a few recent screenshots, with the original conversation no longer available. The summary therefore has to hold everything required to carry on. Anthropic's "Best practices for computer and browser use with Claude" (May 13, 2026) enforces this through eight mandatory headings in an example prompt named `COMPACT_PROMPT`:

```
1. USER INSTRUCTIONS:
2. TASK TEMPLATE (if this is a repeatable workflow):
3. CONSTRAINTS AND RULES:
4. ACTIONS TAKEN:
5. ERRORS AND FIXES:
6. PROGRESS TRACKING:
7. CURRENT STATE:
8. NEXT STEP:
```